With the default expiry of 2,555 days in place on your Enterprise Frontier Safeguards (beta) bucket in Amazon S3, a summary still expires at 28 days, since that limit arrives first. Its earlier version, left behind by expiry, replacement, or deletion, lasts 3 days at most. The 28-day limit applies only if it comes sooner than the number in `ReviewExpiryDays`, the CloudFormation value that Terraform calls `review_expiry_days`.